**I keep mixing up single sign-on and agent tokens in self-hosted Claude Managed Agents. What does each one do?**

They're two optional identity features that the hosted service doesn't have, and they work in different directions.

Single sign-on covers tokens coming into your server. The server accepts tokens from your OpenID Connect identity provider and assigns roles by group. The server API key keeps working alongside it.

Agent tokens cover calls going out. A short-lived, signed token is sent with an agent's MCP calls, so the receiver can verify which agent is calling. Choose single sign-on for access to the server, and agent tokens for proving an agent's identity on MCP calls.